The most recently created session comes at the top when a Claude Enterprise organization lists conversations that ran on users' machines through the Compliance API, and older ones follow in reverse chronological `created_at` order, with ties settled by a fixed server-side ordering. A response stops at 100 entries unless the caller asks for a different size, and 500 is the ceiling. The query parameter that sets this size on `GET /v1/compliance/apps/sessions/local` is `limit`.